Out in the orchard, a grower asks an irrigation app's agent to poll every soil sensor, a custom tool call that takes minutes over a weak rural connection. Meanwhile she wants to ask about tomorrow's watering plan and get an answer before the polling ends.

The option built for this in Claude Managed Agents (beta) is async tools. With async tools on, the agent keeps working and responds to messages while its tool calls are still running, so the watering question doesn't have to wait for the last sensor.

The developer turns the option on when creating the session (the running agent instance) by setting `async_tools` to `{"type": "enabled"}`. One warning comes with it: async tools change how the client answers tool calls. The code that returns sensor readings should be checked against the async tools guide before the setting ships.